Factual grounding through direct quotes changes the order of work on long inputs. For a task involving a document of more than 20k tokens, the prompt asks Claude to pull out word-for-word passages first and only then carry out the task itself. The response ends up anchored in what the text actually says, which reduces hallucinations, the statements that are false or inconsistent with the given context. They become less frequent but remain possible.